**Q: QuickNode connector for Claude: which tools cover endpoints?**

Four tools handle endpoint management in the QuickNode connector listed in the Claude marketplace:

- `list-endpoints`
- `get-endpoint`
- `create-endpoint`
- `delete-endpoint`

Between them they cover listing endpoints, fetching one, creating one and deleting one. Alongside these sits `list-chains`, a tool for listing chains. The marketplace listing says the connector manages endpoints across 80+ chains and 135+ networks from natural language. Security, rate limits, logs and metrics for an endpoint are handled by other tools in the same connector, such as `list-endpoint-security` and `get-endpoint-metrics`.